**From five environment variables to a list of review notices**

Five environment variables feed the curl request that retrieves Anthropic's compliance review notices on Claude Platform on AWS: `AWS_REGION`, `AWS_ACCESS_KEY_ID`, `AWS_SECRET_ACCESS_KEY`, `AWS_SESSION_TOKEN` and `ANTHROPIC_AWS_WORKSPACE_ID`. The region is used twice, once in the hostname and once in the SigV4 signing string. With them set, this command calls the beta List Review Notices endpoint:

```bash
curl https://aws-external-anthropic.$AWS_REGION.api.aws/v1/compliance/review/notices \
    -H 'anthropic-version: 2026-10-21' \
    --aws-sigv4 "aws:amz:$AWS_REGION:aws-external-anthropic" \
    --user "$AWS_ACCESS_KEY_ID:$AWS_SECRET_ACCESS_KEY" \
    -H "x-amz-security-token: $AWS_SESSION_TOKEN" \
    -H "anthropic-workspace-id: $ANTHROPIC_AWS_WORKSPACE_ID"
```